Tines 3B is an enterprise AI platform powered by Claude, the AI model from Anthropic. It has a listing on the Claude Marketplace on claude.com. The listing presents Tines 3B as a product for building, deploying and operationalizing AI software securely, with visibility and control that extend across the whole enterprise.